Security posture activities (`org_security_control_attestation_updated`) can become queryable in the Compliance API Activity Feed well after their `created_at`, so catching them means reading past time again. An integration that consumes the entire feed should do this at two scales, not just one. On each run it looks back over a fixed window of 4 hours, and once a day it looks back 15 days, deduplicating on `id` because runs overlap. These are the 4-hour re-read and the daily 15-day re-read.